Making the text of a scanned PDF searchable, selectable and copyable is the purpose of a connector in the Claude marketplace. The method is to add a text layer to the scan, and it applies to PNG and JPEG images as well as to scanned PDFs. The conversion into a searchable PDF takes place within the chat with Claude. This connector is called GetSearchablePDF.